Who can revoke a key for a customer's Claude traffic depends on who holds that key, whether the platform or the customer, and the revocation covers the traffic that uses it. A customer who needs this ability therefore needs a key of their own. That is the holder rule for keys in Enterprise Frontier Safeguards (EFS), and it is one reason to use a customer's own bucket and key.